Version numbers don't line up across model families when planning discounted refusal retries on Microsoft Foundry (hosted on Azure). For Sonnet, the supported versions are Claude Sonnet 5.6 and Claude Sonnet 5.5. For Opus, they are Claude Opus 5.5 and Claude Opus 5, and Claude Opus 5.6 is not among them. This list applies to fallback credit, the beta Messages API feature in which a refusal's token lowers the price of a retry on another model.